**Finding the details of a failed Analytics API request**

When you need help from your Anthropic representative with a failed call to the Claude for Government Analytics API (beta), the identifier to look for is `request_id`. An error doesn't always include it, and the same is true of `code`, whereas a `message` is part of every error. Failures come back as JSON, and all three of these fields live in the response's `error` object.